Two coworkers can open Claude Desktop on Claude for Government and find different models listed in their model pickers. One thing to compare is what their organization assigned to each of them: the seat tier, which determines the models that the picker lists. If both people are on the same seat tier and one still lacks a model, that person's Claude Desktop may need an update.